**Q: Can I run Claude Fable 5 under zero data retention? I figured retention terms were the same for every Claude model.**

No, Claude Fable 5 (`claude-fable-5`) isn't available under zero data retention. Retention requirements can be model-specific, and this model has one: it requires 30-day data retention. That condition was part of its launch on June 9, 2026.

Claude Fable 5 launched as open to all customers, but that availability comes with the 30-day requirement attached. Using the model means operating under 30-day data retention, so don't assume that the retention terms you have with another Claude model also apply to Claude Fable 5.